**How the MCP tunnel proxy treats request paths**

The proxy, Anthropic's routing component in an MCP tunnel stack on Claude Platform (research preview), hands the request path to your upstream Model Context Protocol (MCP) server exactly as received. The tunnel therefore has no say in which path is correct. Look it up in the documentation of the server itself. FastMCP with the `streamable-http` transport listens at `/mcp`, giving a URL like `https://echo.YOUR_TUNNEL_DOMAIN_HERE/mcp`, while another server might expect `/` or a custom path.